The Litera comparison engine, which produces redlines when documents are compared through Litera in Claude, is described in the company's Claude marketplace listing as rules-based. The listing says the engine was refined over 30 years of legal comparison. It also claims that the engine detects every change in text, tables, headers, footnotes, and more.